A public library's circulation assistant has Claude work through several branches in one script. The developer wonders what happens after the first branch's numbers are sent back: does the script start over, or is the answer now finished?

Under programmatic tool calling on the Claude API, where Claude Opus 5.6 calls your tools from code in a code execution container (`code_execution_20260120` or later), the code resumes at the point where it stopped and processes the returned data. The response to that continuation then takes one of two forms. It may pause once more, presenting further programmatic `tool_use` blocks that need results. Or the code execution completes and Claude carries on with the turn. The client should handle both after every continuation, checking `stop_reason` and the `caller` on each `tool_use` block to see which occurred.